`migrate-to-parallel` is a skill in the Parallel plugin for Claude. It migrates web-data integrations built on Exa, Tavily, Perplexity or Firecrawl to the appropriate Parallel products. The skill's description sets two requirements for that work: the migration is complete, and the application's behavior is preserved. It is meant for use when replacing these providers' SDKs.